A morning brief routine in Claude Tag, which is scheduled work that posts to your direct message (DM) with Claude, can be sharpened once the first brief arrives. Reply in that brief's thread with what would make it more useful. Feedback can cover the format ("more scannable, always include links"), something to track over time, or what to prioritize. Then ask Claude to update the routine with it.